A teaching assistant keeps three Claude Code plugins for a programming course in subfolders of one repository. She pointed the catalog entry at `plugins/grader`, and the check answered `Invalid string: must start with "./"`.

A relative-path plugin `source` in a Claude Code `marketplace.json` has to begin with `./`. It resolves from the marketplace root, the directory that contains `.claude-plugin/`, not from `.claude-plugin/` itself. The corrected entry reads:

```json
{
  "name": "grader",
  "source": "./plugins/grader"
}
```

Two forms are exempt from the prefix rule: the value `"."`, and a bare name under `metadata.pluginRoot`. Any other relative path without `./` is an error in `claude plugin validate`. The specific message appears from Claude Code v2.1.285; before that version, the same mistake printed `Invalid input`.